Helga administers her manufacturer's source-control server and wants to see whether the link between it and the company's Claude Code setup is up and carrying traffic. In one deployment her dashboard panel shows a value, and in another it is blank.

Claude Code self-hosted environments are in public beta on Team and Enterprise plans. Their orchestrator, which starts runners as sessions queue, reports on the SCM (source control) connector through two Prometheus series. `claude_code_self_hosted_orchestrator_scm_connector_connected` is `1` when the connector's WebSocket is open and `0` while it is dialing or backing off. `claude_code_self_hosted_orchestrator_scm_connector_requests_forwarded_total` is the cumulative count of HTTP requests proxied to the configured SCM host since process start.

Both series are absent when `--scm-connector-host` isn't set. For the blank panel, Helga should first check whether that orchestrator was started with the flag.